**Q: Our team keeps writing Claude Code slash commands and then nobody remembers how they work. Does Anthropic say anything about where the docs for a command should live?**

Yes. The plugin-dev plugin in the GitHub repository anthropics/claude-plugins-official has a command-development skill, and one of its reference files, `documentation-patterns.md`, collects strategies for making Claude Code slash commands self-documenting and maintainable. Its position is that documentation belongs inside the command itself, so that the people who run the command and the people who maintain it can reach the documentation immediately. The reasoning it gives is that well-documented commands are easier to use, to maintain and to distribute. For your team, that means writing the explanation into each command's own file.